With a full afternoon of meetings ahead, a junior associate has one hour to check the legal references in an AI-drafted review of a proposed AI tool. He needs to know which ones deserve that hour.

Anthropic's ai-governance-legal plugin, in the claude-for-legal repository, answers this through its use-case-triage skill. Citations that come from model knowledge are sorted into three tiers:

- `[settled]` for stable, well-known references, still verified before certifying but at lower priority.
- `[verify]` for real citations that should be verified, such as effective dates and thresholds.
- `[verify-pinpoint]` for specific article, annex, subsection or paragraph references, which carry the highest fabrication risk and are always verified against a primary source.

The skill tells Claude never to strip or collapse the tags. The tiering surfaces the real verification work, and, in the skill's words, "a reader who verifies everything verifies nothing."